Seven marketing tasks each have their own slash command in one Anthropic plugin. Drafting content uses `/draft-content`, building a campaign brief uses `/campaign-plan`, and checking a draft against brand standards uses `/brand-review`. Comparing competitors is `/competitive-brief`, reporting results is `/performance-report`, auditing SEO is `/seo-audit`, and designing multi-email sequences is `/email-sequence`. All seven belong to the Marketing plugin in anthropics/knowledge-work-plugins.